On runners under the egress rule for the self-hosted Agent Proxy (public beta), the Claude Code session should be the one that pushes work to your git host. Pushes started on the runner's side bypass the proxy, so the egress rule stops them. Two sources produce such pushes: a lifecycle hook, and the runner flag `--push-outcome-on-release`. If either one fails to reach your git host behind the proxy, move the push into the session.